**Advice for a fresh install that doesn't fit an upgrade**

Two developers at a language-learning startup hit the same startup error. One installed from scratch this morning and fixed it with a single line. The other is moving an existing stack to a newer release and asks to copy that line.

In the development Docker Compose stack of self-hosted Claude Managed Agents, `docker compose up` can stop with `required variable CMA_PG_USER is missing a value`. On a new install, add this line to `.env`:

```text
CMA_PG_USER=cma_server
```

Then start the stack again:

```bash
docker compose up --build -d
```

The second developer should not copy it. When upgrading a stack, don't add the line. Follow the separate upgrade fix for a missing `CMA_PG_USER` instead.